While reading through the sample settings his organization is about to deploy, a systems administrator named Kwame spots a key whose name mentions classifying shell commands. He tests a computer with and without it and sees no difference, so he asks whether it's broken.

The key is `classifyAllShell`, in Claude Code's example `settings-hipaa.json` from the anthropics/claude-code GitHub repository. The HIPAA settings example README discusses it under auto mode, the mode where a classifier reviews each action in place of a person, and states that `classifyAllShell` changes nothing until the organization adds managed allow rules. Managed rules are the ones an administrator puts in `managed-settings.json`, which is the name this example file is deployed under. Kwame has added no managed allow rules yet, so seeing no effect is the expected result.